**Thinking tokens: inside the output total, then input**

Thinking tokens, the tokens Claude spends reasoning, are included in the Claude API's output token count. They should not be added on top of it. One example turn of a tool-using agent on Claude Opus 5.5 reported 595 output tokens, 99 of which were for thinking, so the turn's output was 595 and not 694. Thinking also counts again afterward in a different role: it is sent back with the history and returns as input on later requests.